A medical director is drafting the letter that goes out when a request is refused, and she wants it to explain each ground for the refusal without retyping that section every time. Her organization uses the Prior Authorization Review skill from anthropics/healthcare.

Denial letter templates in the skill have one placeholder of their own, `[DENIAL_REASONS]`. The skill replaces it with a formatted list of specific denial reasons with explanations. She places it alongside placeholders common to all letters:

```
Member: [MEMBER_NAME]
Service: [SERVICE_DESCRIPTION]
Reasons for denial:
[DENIAL_REASONS]
```

The file name needs "denial" or "deny", as in `deny_letter.txt`, to be recognized. In default mode the AI recommends only APPROVE or PEND and never DENY, and the payer organization remains fully responsible for all final authorization decisions.